**How should I audit our custom inference headers so that self-hosted Claude Managed Agents 0.20.0 actually starts? We're on 0.18.0.**

Take each name under `inference.headers` and replace its underscores with hyphens, because that is how 0.20.0 reads it. Then look for two problems, either of which stops the server from starting.

One is a reserved name. For example, `x_api_key` is read as `x-api-key`, which is reserved, so delete it. The other is a repeat: `x_region` and `x-region` count as the same header, so keep only one of any two names that differ just by `_` and `-`. Make the edits before upgrading, in the new release's files. Release 0.18.0 treats these names differently, so a configuration that starts today can still fail on 0.20.0.